**Q: Getting a 403 from Claude Platform on AWS. A teammate says I probably never set the workspace ID. Is that the likely cause?**

Not with an SDK client. A 403 tells you the request made it to the server. Had the `workspace_id` or the region been absent, the client would have thrown at construction and sent nothing. There are two things to check:

- **A wrong `workspace_id`.** The ID routes requests to your Claude workspace, so compare the value in `ANTHROPIC_AWS_WORKSPACE_ID` or your constructor argument with the workspace you meant to use.
- **A missing IAM action.** The principal, meaning the AWS identity making the call, may lack an action that the request needs. The IAM actions reference for Claude Platform on AWS lists them.